**How Lokalise Adopted Claude, Stage by Stage**

Lokalise, a localization platform for global software teams, brought Claude into its AI translation engine in the stages below, as told in its case study on claude.com.

1. **Speed and cost came first.** CMO Etgar Bonar said Lokalise's AI work started with getting customers translations faster and more cost-effectively. The company soon concluded that "quality matters just as much," and it built an AI-driven process meant to bridge machine and human translation without giving up efficiency.

2. **Claude was selected.** Lokalise evaluated multiple AI models across language pairs, which are combinations of a source and a target language such as English to Portuguese. Claude became one of its five engines. Bonar said Claude ranked number one of the models tested, with the best results consistently across all benchmark metrics.

3. **Integration needed little rework.** The version integrated was Claude 3.5 Sonnet. The case study credits Anthropic's clear documentation and stable API performance, and Bonar said that minimal adaptation was required. Lokalise quickly set up an A/B test framework, evaluated numerous language pairs and began deployment without major backend rework.

4. **Results were measured.** For selected language pairs, translations ready to publish without post-editing (manual editing after AI translation) rose by up to 5% over Lokalise's baseline using other models.

5. **Next steps were set out.** Lokalise planned to use retrieval augmented generation (RAG) to tailor translations to individual customers' styles and context. It also planned to have Claude evaluate translation quality through the Multidimensional Quality Metrics (MQM) framework, so that customers could decide which translations need review and which can be published immediately.